**How unattended work is preserved in Claude Code**

Work gets committed and pushed so that it is kept, a draft pull request appears only if the task needs one, and the final message always says where the work can be found. Git instructions written in CLAUDE.md are followed along the way. Claude Code 2.1.221 (August 4, 2026) established this behavior for background sessions.